**What does the 1Password connector in the Claude marketplace actually do?**

It connects 1Password, the password manager, to Claude Duet so that you can hand off tasks that need a login without sharing your passwords. The listing's tagline is "Sign in to sites with your saved logins." If a job you give Claude Duet involves a site with a sign-in page, the connector lets Claude Duet ask 1Password for the login. For now the connector is available only in Claude Duet, so it doesn't work in other Claude products.